"Fix the generator, not the filter" is the eval-audit-and-sweep audit checklist's advice for generated tasks, from Anthropic's "Picking the Right Model" workshop. It covers eval tasks produced by a pipeline, whether templated, synthetically generated or model-written. Problems found in the output are usually symptoms of something upstream, and patching individual bad items or adding a post-hoc filter tends to leave siblings of the same bug in place. The checklist therefore has Claude suggest adjusting the generator and regenerating.